Lucia's marketing agency keeps many Zoom boards, and she wants a developer to set up a container for each client automatically, rename it when needed and see what is nested beneath it.

Such containers are projects in the Zoom Whiteboard API. According to the Whiteboard reference in the Zoom plugin, a partner-built Claude plugin in Anthropic's knowledge-work-plugins repository, Project is the largest tag, with 12 operations. Six of them concern the projects themselves:

```
GET    /whiteboards/projects
POST   /whiteboards/projects
GET    /whiteboards/projects/{projectId}
PATCH  /whiteboards/projects/{projectId}
DELETE /whiteboards/projects/{projectId}
GET    /whiteboards/projects/{projectId}/subprojects
```

On the first path, GET lists all projects and POST creates one. With a `projectId`, GET fetches a project, PATCH updates its basic information and DELETE deletes it. The final call lists subprojects, which answers Lucia's question about nesting.